**Polyglot shop: how does each SDK fetch self-hosted Managed Agents work stats?**

*Our ops tools are split across several languages. What is the queue statistics call named in each, and what comes back?*

Every SDK wraps the same beta endpoint, `GET /v1/environments/{environment_id}/work/stats`, which reports the work queue state of one self-hosted Claude Managed Agents environment.

- Python, TypeScript, Ruby: `client.beta.environments.work.stats()`
- Go, C#: `client.Beta.Environments.Work.Stats()`
- Java, Rust: `client.beta().environments().work().stats()`
- PHP: `$client->beta->environments->work->stats()`
- CLI: `ant beta:environments:work stats`

The response is an object typed `work_queue_stats` with four fields: `depth`, `pending`, `oldest_queued_at` and `workers_polling`. An empty queue with no active workers looks like this:

```json
{
  "type": "work_queue_stats",
  "depth": 0,
  "pending": 0,
  "oldest_queued_at": null,
  "workers_polling": 0
}
```

Call it from outside the worker host with your organization API key.